**The Claude API error told me to remove a thinking block. I did, and now the same error points at another one. What gives?**

Deleting only the named block isn't enough to clear "The block is bound to a different conversation." The error then reports the next invalid block. To fix it by hand:

1. Delete the block the error names, along with every `thinking` and `redacted_thinking` block that follows it.
2. Leave all other blocks in place and send the request again.
3. Never restore the deleted blocks later.

One exception widens the first step. If your history has `role: "system"` messages, or two messages in a row with the same role, strip every `thinking` and `redacted_thinking` block, because the position in the error may not match your array.